When the API rejects images as the wrong size and names the offending ones, Claude Code drops only those and leaves the other images in place. The dropped images do not come back in subsequent turns. The behavior depends on the API listing the images, and it arrived as a recovery improvement in Claude Code 2.1.333, released November 30, 2026.